Look up `CMA_SANDBOX_MAX_IDLE` before stopping the new stack in a Docker Compose rollback of self-hosted Claude Managed Agents. The value that counts is the one in the new release's `.env`. Add 1 minute to it and wait that long, which gives idle sandboxes the chance to save their memory store files. With defaults, the total is 2 minutes.